Key coverage for MCP requests and responses on a Claude Enterprise MCP tunnel follows the Claude product that sends them. An organization using customer-managed encryption keys should therefore look at that product's key coverage to learn how MCP traffic is treated. Tunnel data such as tunnel names and certificate authority (CA) certificates falls under a separate rule.